**Handling an unknown task ID in the TypeScript Agent SDK**

A lookup for a task ID that isn't found yields `task: null`, so code has to test for `null` before reading any fields. For a known ID, the same `task` field holds the complete record, made up of `id`, `subject`, `description`, `status`, `blocks` and `blockedBy`. The tool that behaves this way is `TaskGet`. Outside Claude Opus 4.7, Claude Sonnet 4.6, Claude Haiku 4.5 and earlier models, it is opt-in as of Claude Code v2.1.268 (SDK v0.3.268).

```typescript
function show(output: TaskGetOutput) {
  if (output.task === null) return console.log("Task not found");
  console.log(output.task.subject, output.task.blockedBy);
}
```